`low`, `high` and `max` are the alternatives to the recommended `medium` effort on Claude Sonnet 4.6. The effort parameter (`output_config.effort` in the Messages API) controls how many tokens Claude spends. `low` serves high-volume or latency-sensitive workloads, and it suits chat and non-coding use cases that prioritize faster turnaround. `high` is for complex reasoning and tasks where quality matters more than speed or cost. `max` is for tasks requiring the absolute highest capability with no constraints on token spending.